The MCP Progressive Disclosure Working Group cannot approve changes to the Model Context Protocol specification by itself, and the path depends on the kind of change. An additive spec change needs consensus in the working group first and then Core Maintainer approval. A breaking or fundamental spec change needs those same two steps plus a wider review.